**Questions and answers: tagging your work with the 4Ds**

*What are the 4Ds?*
They are Delegation, Description, Discernment, and Diligence, the four competencies that make up the 4D Framework for AI Fluency. Claude Academy teaches the framework in its AI Fluency for Builders course.

*What does the course ask learners to tag?*
Learners bring a builder brief, the document they created in the lesson before the 4D Framework lesson. They read through it and label each goal, concern, or task with whichever competency it relates to most.

*How can I tell which tag an item gets?*
Each competency matches a kind of question that builders ask:

- "Should AI handle this part of the build or not?" is Delegation, the choice of what goes to AI and what stays with you.
- "How do I get my requirements and intent across clearly?" is Description, which covers saying what you need and how AI should approach it.
- "Can I trust what AI produced?" is Discernment.
- "Who is accountable for what ships, and how is it tested?" is Diligence.

*What if an item seems to fit two competencies?*
The tagging step asks for the competency the item relates to most, so choose the closest match.

*Why count the tags afterward?*
The most frequent tag reveals where your attention is already focused, and that competency is usually the one where gains arrive fastest. Suppose a brief has ten items and six of them worry about explaining requirements. Description dominates that brief, so its author would usually see the quickest improvement in that competency.